The Zoom plugin's Meeting SDK Android reference, in the anthropics/knowledge-work-plugins repository, keeps a short list of contradiction and drift notes about Zoom's documentation. One of them observes that the Meeting SDK Android docs contain both legacy and current path variants. Specifically, `add-features` sections exist alongside `custom-ui/default-ui` sections in the same documentation.